The effort sweep for Claude Opus 5.5 on Anthropic's internal agentic-coding benchmark ran September 19 to 20, 2026, over 370 repository tasks with no advisor model. Effort is a per-request setting that trades cost for intelligence. The solve rates and costs per attempt were:

- `low`: 74.8% for $0.35 USD
- `medium`, the model's default: 86.6% for $0.84 USD
- `high`: 88.4% for $1.38 USD
- `xhigh`: 91.1% for $4.11 USD

Five attempts per task stand behind the `medium` and `high` figures, and one attempt per task behind `low` and `xhigh`.